**A user hit the stop button in my app and I interrupted the Claude Managed Agents session. There's a custom tool call from just before that, marked `allow`, that I haven't executed yet. Run it anyway?**

Skip it if the call has closed. An interrupt is one way a custom tool call can close before your application gets to it, and a call that closed before you ran it should not be run.

So a custom tool handler in Claude Managed Agents (beta) has two things to look at before executing: the call's `evaluated_permission` value (`allow`, `ask` or `deny`), and whether the call has closed in the meantime. An earlier `allow` outcome doesn't change the rule for a closed call.